# Choosing a `geometry_path`: a decision guide

Each geometry estimate in the claude-for-manufacturing plugin, the record that `rfq-to-quote` passes to `quote-build`, carries a `geometry_path` of `C2`, `C1`, `B`, `A` or `none`. The value comes from the intake form's `geometry_path`, after any reclassification at `rfq-to-quote` step 7. A second field, `origin`, records how the model came about.

**No geometry in the package?** A repeat part named by number only is `none`. No estimate is produced. The line is priced from its routing or actuals after Gate 3, or a question goes back to the customer.

**Text specifications and no drawing?** That is `A`. It is built with the same calls as C2, with every dimension and tolerance marked `from_text`. Origin is `built_from_text` or `hand_entered`. It supports a ROM (rough order of magnitude) only, never a firm quote.

**A STEP or other 3D file and no drawing?** That is `C1`, origin `customer_step` or `hand_entered`. The file is imported and read, and nothing is generated. STEP import through the connector is unverified, and so is reading the STEP as text without CAD. A line that also has a drawing is C2.

**A drawing plus a different prior part named as the starting point?** That is `B`, origin `adapted_from_prior`. The prior model is opened, the drawing's changes are applied, and the result is saved as a new document, never over the prior model. A new revision of the same part is C2. An unavailable prior model sends the line to C2, and the estimate says so.

**A drawing otherwise?** A PDF, image or text extract is `C2`. The model is generated from its dimensions, tolerances and notes, with origin `built_from_drawing` or `hand_entered`.

The field records the path that actually ran, so a B line that fell back reads `C2` and `built_from_drawing`.